Requests from a video-script generator's agency clients are still succeeding, yet nothing new has reached the storage bucket since a policy change that morning. The developer considers leaving it in the backlog until next week.

Two clocks make that risky under Enterprise Frontier Safeguards (EFS), the beta feature (Preview on Google Cloud) that stores retained prompts and responses in the platform's own bucket. When a bucket becomes unavailable on Claude Models on Google Cloud (Google managed), a grace period of up to 24 hours applies. After it, requests to the models that EFS covers are refused for every end customer who uses that bucket. Records that can't be written within 72 hours are lost.

The platform should restore access to the bucket and tell its Anthropic account team right away.